**Q: I'm new to iPhone. I opened the App Store to update Claude, but I can't find any list of apps waiting for updates. Where is it hiding?**

Look at the top of the App Store screen and tap the "My Account" button or your photo. Then scroll down, and the pending updates come into view. That list is where a pending update for Claude for iOS shows up, and tapping "Update" next to Claude for iOS moves the app to the newest version.

If your app is Claude for Intune, the managed version of Claude for iOS for Enterprise plans, and your organization installed it through Intune, your IT team controls when it updates.